`session.usage` immediately precedes the budget pause on a Claude Managed Agents event stream. When a session hits its spend cap, this event reports the final cost, and the very next event is `session.status_idle` with `stop_reason.type` `budget_reached`. A stream loop that handles every event before testing its exit conditions has therefore already seen the cost by the time it breaks. The session resumes only if its `budget` is changed or removed.